A video producer keeps scripts and shot lists in folders on his workstation. On reading that Claude's tasks now run in the cloud, he assumes that Claude can no longer reach those folders. In unified Claude, the Claude Enterprise experience that merges chat and Cowork, local folders and applications stay available through the Claude desktop app, if the user's organization allows it.

Two conditions therefore decide his case. He has to work through the Claude desktop app, because that is the route to files and applications on his computer, and his organization has to permit local access. With both met, he can ask Claude to work with the scripts on his workstation.

Organizations using zero data retention for Claude Code, the HIPAA-ready configuration, or customer-managed encryption keys can't use unified Claude yet.